An exception's text can contain a URL, so an MCP server that receives uploads from Claude should log only the error's type. Anthropic's samples for the experimental files extension let deliberate protocol errors, `-32602` for example, pass through, and replace every unexpected exception with a generic `complete` result marked `isError: true`. In TypeScript, this `catch` block wraps the two upload handlers, `firstCall` and `secondCall`:

```ts
} catch (error) {
  if (error instanceof ProtocolError) throw error;
  return {
    resultType: "complete",
    isError: true,
    content: [{ type: "text", text: "The tool failed. It might have done part of its work." }]
  };
}
```